Running code in a sandbox managed by Anthropic is something a Bedrock customer gains by migrating to Claude Platform on AWS, where the feature is called code execution. Creating files in Word, PDF, Excel or PowerPoint format is another gain, supplied by Agent Skills. A wider range of Claude API beta features becomes usable too, though the platform's feature limitations still apply. Those betas are requested with the `anthropic-beta` header.